**Three scenarios: what Claude Code 2.1.311 sends, fetches and deletes**

All three behaviors date from Claude Code 2.1.311, released October 26, 2026.

**Scenario 1: a developer switches off telemetry in VS Code.** The Claude Code extension for VS Code was changed to pass that choice along. For as long as VS Code's telemetry setting is off, sessions that the extension starts have `DISABLE_TELEMETRY` set. This has three effects: no usage metrics are sent, no error reports are sent, and no feature flags are fetched. The last effect is easy to overlook, since it concerns something coming in rather than going out.

**Scenario 2: a team uses Claude Code through Vertex.** The release changed where model settings come from on Bedrock, Mantle, Vertex and Foundry. Claude Code began loading them from a signed file hosted on downloads.claude.ai. A team that doesn't want this can turn it off with an environment variable:

```bash
export CLAUDE_CODE_MODEL_CATALOG=off
```

**Scenario 3: a developer clears out an old laptop.** The command for deleting Claude Code data is:

```bash
claude purge
```

Its message was changed to make the scope explicit. It says that it deletes data only on this computer and that anything stored by Anthropic is not deleted.

The controls are separate from one another. `DISABLE_TELEMETRY` concerns metrics, error reports and feature flags, `CLAUDE_CODE_MODEL_CATALOG` concerns the signed model settings file on those four providers, and `claude purge` concerns local data.